A photographer who codes on the side has a Ruby script that uploads files from a folder to Anthropic's API. Following an early example, he opens each file himself and passes the handle. He would rather point at the file's location, and sometimes he needs to state what kind of file it is.

The Anthropic Ruby SDK (anthropic-sdk-ruby) gained both options during its prerelease period. Version 0.1.0-beta.2 (2025-04-09) began accepting `Pathname` alongside raw IO handles for file uploads, so he can pass a `Pathname` object, and his existing handles remain an accepted form. Version 0.1.0-beta.7 (2025-05-15) added support for specifying the content type with the `FilePart` class.

For a plain upload, a `Pathname` is enough; when the content type must be explicit, he should use `FilePart`.